# Worked example: adding a private GitHub marketplace to Claude

Dana has a Claude Pro plan and keeps several Claude plugins in a private GitHub repository. Each plugin packages skills, MCP connectors, and commands and agents for adding as one unit. She wants them on her Claude account.

The plugins page at claude.ai/customize/plugins gives her three options. She could select a plugin already listed there and then **Add**, but hers aren't listed. She could use **Add > Upload plugin** with a plugin file. Her plugins already sit in a Git repository, though, and a Git repository that contains plugins is what Claude calls a plugin marketplace. She picks **Add > Add marketplace**.

The dialog takes a repository URL or, for GitHub, the `owner/repo` shorthand. Either of these forms identifies the same repository:

```text
https://github.com/your-org/your-plugins
your-org/your-plugins
```

Because the repository is private, Claude needs access to it. Dana connects her GitHub account when the dialog asks, and she gives the Claude GitHub App access to the repository. Had either step been missing, the dialog would have told her and offered **Connect GitHub** or **Install the Claude GitHub App**.

The marketplace's plugins now appear on the page alongside the others. Anthropic's validation and security scan cover plugins listed in the directory, and these came from a marketplace URL, so they weren't checked. Dana wrote them herself and trusts them; a stranger's repository would need a reason for trust first.

She selects one plugin and adds it. It is saved to her account, so it is also available in Cowork and Claude Code without another install.